**Two kinds of waiting in a streamed Claude response (PHP)**

A stream can be slow to begin, or it can begin and then go quiet. The Claude API PHP SDK's `createStream()` method applies the timeout to the first case only: it bounds how long the caller waits for the response to start. Once data is flowing, a pause isn't limited by it. Covering the second case takes an additional setting on the Guzzle HTTP client, `'read_timeout'`. Error handling should expect that failure from the HTTP client, since the SDK is not the one that raises it.